**Q: Base44 only uses Claude inside the app builder that customers see, right? Nothing on the business side?**

That's mistaken. Anthropic's Base44 case study says internal teams at Base44 also rely on Claude for operational tasks. The example it gives is marketing email: messages that previously required multiple tools and iterations now get drafted and coded in one place. This use is separate from the core product, where Base44 turns natural language descriptions into functional applications and routes scaffolding, UI design and code generation to Claude. The case study cites the email work to show that Claude's impact at Base44 extends beyond that core product.